It is late, and an investment banking analyst wants to know what remains before he can call a populated forecast workbook finished and send it to his vice president.

Anthropic's financial-services repository answers this in its 3-statement-model skill, found in the model-builder plugin, which sets a final review for Claude before a model counts as complete. The review has five parts:

1. If the model has scenarios, toggle through all of them and verify that the checks pass in each case.
2. Review every #REF!, #DIV/0!, #VALUE! and #NAME? error, and resolve or document it.
3. Confirm that all input cells are populated by searching for placeholder values.
4. Verify that units are consistent across all tabs.
5. Save a clean version before making any additional modifications.

A model whose checks pass in only one of its scenarios has not cleared the first step.